No separate SDK or command-line client is needed when the Claude Managed Agents service moves onto your infrastructure. The SDK and the `ant` CLI work there because the API is identical to the one that Anthropic hosts, and the general Managed Agents documentation carries over too. Some features exist on Anthropic's hosted service alone, so check the differences before you decide. This API-compatible service, run by you, is the server of self-hosted Claude Managed Agents.